**`tests/test_auth_system.py` in Anthropic's TDD example**

`tests/test_auth_system.py` is the file shown as Claude Code's response to the test-writing request in the test-driven development example of Anthropic's guide "Scaling agentic coding across your organization". It is Python written for pytest, with its tests inside the class `TestUserAuthentication`. Comments divide them into four groups: registration, login, JWT token and password reset. The file begins with these imports:

```python
# tests/test_auth_system.py
import pytest
import jwt
from datetime import datetime, timedelta
from unittest.mock import Mock, patch
from auth_system import AuthSystem, User, AuthenticationError, ValidationError
```